**Estimated spend**, as shown on the beta **Analytics** page in the Claude for Government tenant admin portal, covers usage on self-managed tiers. It is calculated before any discount in the customer's agreement, and it is an estimate, not the invoice. **Requests and tokens** have a wider scope on the same page, since they cover usage on both Anthropic-managed tiers and self-managed tiers.